**A row's `starting_at` in Get Token Usage By Dimension**

`starting_at` on each row of the response from the Claude API's beta endpoint `GET /v1/organizations/analytics/usage` marks the inclusive start of the period that row covers, as an RFC 3339 UTC timestamp. When the request sets a time-bucket width (`time_bucket_width`), the value is the start of the row's bucket. Otherwise it is the requested `starting_at` rounded down to the hour, so a request for `2026-09-01T10:25:00Z` yields rows starting at `2026-09-01T10:00:00Z`. Organizations with HIPAA readiness enabled cannot use the endpoint.